**Worked Example: A Seven-Meeting Wednesday**

A user asks Claude in Chrome, the extension that lets Claude act on web pages in Chrome, to prepare them for Wednesday, December 18. Claude opens Google Calendar, checks who is attending each meeting, and switches to Gmail to look for related threads with those people.

Claude reports seven meetings, in a summary arranged by what needs attention.

*External meetings needing prep.* The Acme Corp quarterly review at 10:00 AM has three attendees from @acme.com, and a Dec 12 email thread shows them asking about API rate limits. The DataFlow vendor intro at 2:00 PM comes with a capabilities deck, sent Dec 15, that the user has not opened.

*Missing logistics.* The Acme review has no room, so Claude suggests Sequoia (seats 6). The Team planning sync also has no room, and Birch (seats 8) is available. The Design review lacks a video link, but Claude found a Meet link in a thread with Sarah.

*Ready to go.* Standup, the Marcus 1:1 and the End of day sync need nothing.

Claude closes by asking whether to book the rooms and add the link. Having reviewed the fixes, the user approves and asks for a room on the 6th floor if one is available. Claude can make these changes on the calendar events themselves.

Because the Acme call is important, the user follows up:

```
For the Acme meeting, can you summarize the last few email threads I've had with them? I want to know what's been discussed recently and what they might bring up.
```

Claude can then summarize the recent correspondence with those contacts, showing what has been discussed and what might come up.